After buying yet another tool that only speeds up one step, a marketing technology lead struggles to explain what his executives really want. Eric Pace, who leads the AI Center of Excellence at Cox Communications, had been fielding the same request from leadership for five years. In the Claude case study dated June 29, 2026, he put it this way: "We want actual marketing automation," and "not automated steps in the flow, not more SaaS applications that make it easier for humans to do what they're already doing." The distinction gives the lead a test for any purchase. As for why the request stood for so long, the case study says the building blocks for that kind of automation did not exist until recently.